Field technicians get long repair walkthroughs from an HVAC app built on `claude-opus-5-6`, often in basements where the signal dies. Regenerating from the top wastes what already arrived.

For Claude 4.6 and later models, an interrupted Messages API stream is recovered in three steps: capture what was received before the error, construct a new request whose user message holds that content and an instruction to continue, and resume streaming. With the Python SDK, where `question` is the original user message and `partial` is the captured text:

```python
with client.messages.stream(
    model="claude-opus-5-6",
    max_tokens=1024,
    messages=[
        question,
        {"role": "user", "content": f"Your previous response was interrupted and ended with {partial}. Continue from where you left off."},
    ],
) as stream:
    for text in stream.text_stream:
        print(text, end="", flush=True)
```

Streaming resumes from the most recent text block, since tool use and thinking blocks can't be partially recovered. Streams with structured outputs or strict tools are excluded; discard their output and re-send.